**Q: Databricks plus Claude: one connector, right?**

Not in the setup that Claude Academy describes. It uses three Databricks servers, and each one is added to Claude as a separate connector:

1. **Functions Server:** accesses Unity Catalog functions for calculations, business logic, and data transformations.
2. **AI Search Server:** enables semantic search across indexed documents and datasets.
3. **Genie Agent Server:** translates natural language into SQL queries for one Genie Agent. A Genie Agent was formerly called a Genie Space.

You may also notice a Databricks Genie connector in Claude's connectors directory. That one connects to Databricks's Genie One MCP server and is separate from the Genie Agent Server listed here.